The Botanical Garden theme in Anthropic's theme-factory skill comes with a "Best Used For" list naming the content it suits. The list has five entries: garden centers, food presentations, farm-to-table content, botanical brands and natural products. The skill is published in the anthropics/skills GitHub repository, where Botanical Garden is described as a fresh and organic theme with garden-inspired colors.